Emails that are not financial, or that were classified with low certainty, leave the dashboard data and the email's labels unchanged in the Finance Email Tracker example. That listener belongs to the UI State and Components Specification of the email-agent demo in anthropics/claude-agent-sdk-demos. The cutoff is 0.7, and the comparison is strict, so a confidence of exactly 0.7 passes. For a rejected email the handler stops and reports `executed: false`, with a `reason` such as `Not a financial email (confidence: 0.5)`. The TypeScript condition behind this is:

```typescript
!classification.isFinancial || classification.confidence < 0.7
```